Devon's employer keeps its AWS workloads in a GovCloud (US) region, one whose name matches `us-gov-*`. He is setting up Claude Desktop on 3P, the deployment that runs inference through a third-party provider, with Amazon Bedrock. A colleague at another company sent him a working model list in which every ID begins with `us.`, and Devon wonders whether he can paste it in unchanged.

He can't. In an AWS GovCloud (US) region, the inference-profile IDs in the **Model list** start with `us-gov.` in place of `us.`, so he needs IDs that carry the `us-gov.` prefix.

His firewall request also differs from his colleague's. To let Claude Desktop through the firewall in `us-gov-*` regions, the hosts to allow are the FIPS endpoints for Amazon Bedrock, and those are what he asks the network team to open.